**Starter template: a multiplication tool on the Claude Messages API in Go**

Use this skeleton when an application must control tool execution itself, for example to get a person's approval before a call runs. Otherwise the Claude Go SDK's beta tool runner is the recommended option. The template imports `github.com/anthropics/anthropic-sdk-go/v2` and offers only a tool that your code executes.

```go
client := anthropic.NewClient()

mulTool := anthropic.ToolParam{
    Name:        "multiply",
    Description: anthropic.String("Multiply two integers"),
    InputSchema: anthropic.ToolInputSchemaParam{
        Properties: map[string]any{
            "x": map[string]any{"type": "integer"},
            "y": map[string]any{"type": "integer"},
        },
    },
}
tools := []anthropic.ToolUnionParam{{OfTool: &mulTool}}

messages := []anthropic.MessageParam{
    anthropic.NewUserMessage(anthropic.NewTextBlock("What is 12 times 7?")),
}

for {
    resp, err := client.Messages.New(context.Background(), anthropic.MessageNewParams{
        Model:     "claude-opus-5-6",
        MaxTokens: 16000,
        Messages:  messages,
        Tools:     tools,
    })
    if err != nil {
        log.Fatal(err)
    }
    messages = append(messages, resp.ToParam())

    // With server-side tools, handle anthropic.StopReasonPauseTurn here.

    if resp.StopReason != anthropic.StopReasonToolUse {
        break
    }
    // Run the tool calls and append their results as a user message.
}
```

**Parts to change.** Replace the name, description and properties with your own. `Description` is set through `anthropic.String`, and the properties are written as nested maps, so no tagged struct is needed to describe the input. Replace the opening question too.

**Parts to leave in order.** The request is issued on each pass with the latest `messages`. The response is converted from `Message` to `MessageParam` by `resp.ToParam()` and stored before tool processing starts. The stop reason is checked before anything executes: tools run only on `tool_use`, because every other stop can leave a tool call cut off. Once `pause_turn` (a server-side tool at its iteration limit) has been handled, any remaining stop reason ends the loop.